**Our admin who created the key for our Slack automation is leaving next week. Will our Claude Tag scripts stop working when her account goes away?**

No. The Claude Tag API (in beta, for Claude Enterprise organizations) authenticates with an Enterprise Admin API key, and that key is owned by the organization, not by the individual who made it. Her departure doesn't end its validity, so scripts that configure or audit Claude Tag, which is Claude working as a teammate in Slack, can go on using the same key. The same property has a downside: since the key outlives its creator's time at the company, keep it from being shared and keep it out of source control.